The Owner at a podcast network has handed over a credential for automatic certificate setup, and the engineer wants it in the cluster without typing it into a command line. A stale copy from an earlier attempt may still be there.

A Claude Enterprise MCP tunnel on Kubernetes takes this setup token from a Secret named `tunnel-setup`, under the key `setup-token`. The setup component uses it with the beta tunnel certificate API. In bash or zsh, remove any old Secret, then paste the token at a silent prompt:

```bash
kubectl -n mcp-tunnel delete secret tunnel-setup --ignore-not-found
(
  printf 'Setup token: '; read -rs TOKEN; echo
  [ -n "$TOKEN" ] && printf %s "$TOKEN" |
    kubectl -n mcp-tunnel create secret generic tunnel-setup \
      --from-file=setup-token=/dev/stdin
)
```

Success shows as `secret/tunnel-setup created`. The commands assume an install named `mcp-tunnel`; a differently named install uses its own name as the namespace.